**Keeping large fetched pages from eating the context window**

*Web fetch on the Claude API burns tokens on long pages when I need one paragraph. Any fix?*

Switch to a tool version with dynamic filtering. Full webpages and PDFs use up tokens quickly, and dynamic filtering lets Claude write and run code that trims the fetched content before it is loaded into context. You turn it on by choosing `web_fetch_20260209` or any later version, such as `web_fetch_20260318`; the basic `web_fetch_20250910` lacks it. In the Python SDK, pass this to `client.messages.create`:

```python
tools=[{"type": "web_fetch_20260318", "name": "web_fetch"}]
```

The feature works with Claude 4.6 and later models and Claude Mythos Preview. Microsoft Foundry deployments hosted on Azure support only `web_fetch_20250910`, so they can't use it.